**Which route to Voyage AI embeddings fits your language?**

A developer who needs text embeddings (vectors that capture semantic similarity) alongside a Claude application can pick an access route to Voyage AI by language. Python code can use the official package named `voyageai`. TypeScript code has an official client as well. For work from a terminal with `curl`, or from code that uses neither client, plain HTTP requests do the job, and they go to the service called the Atlas Embedding and Reranking API. Anthropic itself supplies no embedding model, so the vectors come from a provider such as Voyage AI by MongoDB.